Suppose an organization sets a finite custom conversation retention period of one year and later lengthens it. Transcripts that expired in the meantime stay gone, so anything needed longer had to be exported before expiry. This is how retention works for Compliance API local session transcripts, the records of sessions on users' machines: the organization's custom period governs even below 6 years. Without one, Anthropic's default of 6 years holds. Organizations that have HIPAA readiness enabled see 30 days.